Markifact's Ad Library MCP is the component described in the Claude marketplace listing for the plugin Ad Library by Markifact. According to Markifact's listing, it finds competitors' ads on five platforms: Facebook, Instagram, Google, TikTok and LinkedIn. The listing also says that it pulls each ad's copy, creatives and dates, and that it compares the messaging and offers that competitors use.